List Compliance Groups is an endpoint of the Claude API that returns a list of groups. It uses the HTTP method `GET` on the path `/v1/compliance/groups`, so the full URL is `https://api.anthropic.com/v1/compliance/groups`. The groups arrive as objects in the response's `data` array, each describing one group with details such as its identifier, name and description.

```bash
curl https://api.anthropic.com/v1/compliance/groups \
    -H 'anthropic-version: 2026-10-21' \
    -H "Authorization: Bearer $ANTHROPIC_COMPLIANCE_API_KEY"
```